**Once a compaction summary exists, is everything older in a Claude async-tools conversation fair game to drop?**

Not everything. Look for async tool calls, the slow ones answered at first with `status: "running"`, that had not finished at the point of the summary. After a compaction summary, two things tied to such a call should stay as they are: the call itself, and the latest result for that call before the summary. Dropping or editing either can fail the prefix check that preserved thinking applies to the conversation.

For example, if an export job was still running when compaction happened, keep its call and its most recent result untouched. The outcome of a failed prefix check is not uniform across the Claude API, because it depends on the model.